A request with a 20-minute server timeout on the Claude API may be stopped before those 20 minutes have passed. When Resumable Messages (beta, header `resumption-2026-10-08`) is enabled, that outcome is delivered as a 200 response, and an application recognizes it by this value:

```json
"stop_reason": "server_timeout"
```

An error path remains for timeouts, but it is narrow. Only a request that generated no new output, or one that the API is unable to stop cleanly, ends in `timeout_error`.